sympy and mpmath are the math libraries included in the container of the Claude API's code execution tool, the server-side tool that runs Claude's code in a Python 3.11 sandbox. A separate utilities group is pre-installed alongside them and consists of tqdm, python-dateutil, pytz and sqlite3. Packages beyond the pre-installed ones cannot be installed at runtime, because the container is cut off from the internet.